# Rebuilding the support lists by subtraction: nine, seven, four, four

Compaction on Claude Platform swaps older messages for an API-written summary, and on models with preserved thinking the thinking blocks in kept turns can remain valid. The feature is in beta on the Messages API. Its platform lists can be reconstructed from one full list and a few removals.

**Start at nine.** The Claude API, Claude Models on Google Cloud (Google managed) and Microsoft Foundry (hosted on Anthropic) all list Claude Fable 5.2 and 5.1, Claude Mythos 5.2 and 5.1, Claude Opus 5.6 and 5.5, Claude Sonnet 5.6 and 5.5, and Claude Haiku 5.5.

**Remove two to reach seven.** Take out Claude Mythos 5.2 and Claude Mythos 5.1, and the result is Claude Platform on AWS. The Mythos models never return in the steps below, so the three nine-model platforms are the only places to use this feature with Mythos.

**Remove three more for Amazon Bedrock.** From the seven, take out Claude Fable 5.2, Claude Opus 5.6 and Claude Sonnet 5.6. What remains is Bedrock's list: Claude Fable 5.1, Claude Opus 5.5, Claude Sonnet 5.5 and Claude Haiku 5.5.

**Remove a different three for Azure-hosted Foundry.** Go back to the seven and take out both Fable models and Claude Opus 5.6. That leaves Claude Opus 5.5, Claude Sonnet 5.6, Claude Sonnet 5.5 and Claude Haiku 5.5, the list for Microsoft Foundry (hosted on Azure).

Microsoft Foundry shows up twice in this exercise, once with nine models and once with four. The hosting option, Anthropic or Azure, decides which list applies.